**My PHP test script creates a throwaway Managed Agents session on each run. How do I clean it up at the end?**

Call `delete` on the beta sessions client of the Claude PHP SDK and give it the session ID:

```php
$client->beta->sessions->delete($session->id);
```

Here `$session` is the object that `$client->beta->sessions->create()` returned, and its ID is the one argument you pass. Two other methods share the name, so check which client you are calling. `$client->beta->sessions->resources->delete()` detaches a single resource from a session, and `$client->beta->environments->delete()` deletes an environment. The one directly on `$client->beta->sessions` deletes the session itself.